Some tools take a long time to finish, and an application on the Claude API may want to reply to the call at once and deliver the outcome afterward. That pattern is called async tools. Before using it, look up the model in the Models API and read `async_tools.supported` in its `capabilities`. A value of `false` means that two request elements each produce a 400 error: a `tool_result` block with `status: "running"`, and the `wait_20261101` tool. With `true`, other grounds for rejection remain possible.